The Clangd LSP plugin brings clangd, the official LLVM/Clang language server, into Claude Code. According to its listing in the Claude plugin marketplace, the plugin gives C/C++ projects three things: real-time error detection, code completion and automatic formatting. These come from the clangd integration, so the listing requires clangd to be installed on the system where the plugin is used.